**Can a Claude Code plugin keep an eye on my app's error log for the whole session and tell Claude when something shows up?**

A monitor does this. It is a shell command that Claude Code launches in the background at session start and leaves running until the session ends, and whatever the command prints reaches Claude as notifications. This monitor tails an error log:

```json
[
  {
    "name": "error-log",
    "command": "tail -F ./logs/error.log",
    "description": "Application error log"
  }
]
```

If you don't want it running from the start of every session, a `when` field can delay it so that it starts the first time a named skill runs.